**Q: If I work through the Claude Academy tutorial on nonprofit data handling and AI policy, what do I actually walk away with?**

Three things. First, a written answer to "how is my data used by Claude?", backed by links to public pages so your executive director, board or legal counsel can verify it themselves. Second, a one-page AI use policy, signed by leadership, that sets clear guardrails for staff. Third, an invitation to your organization's Claude account for every staff member, along with an explanation of what the policy permits and forbids.

That last outcome shifts AI use away from personal accounts and onto the account you govern as admin. The tutorial covers both Team and Enterprise plans.